# Briefing: the data-visualization skill in Anthropic's Data Analyst plugin

Anthropic's GitHub repository anthropics/knowledge-work-plugins contains a Data Analyst plugin named `data`, designed primarily for Cowork, Anthropic's agentic desktop application, and also usable in Claude Code. One of its skills, `data-visualization`, lives at `data/skills/data-visualization/SKILL.md`.

**Contents.** The skill supplies four kinds of material: guidance on selecting a chart, Python code patterns for matplotlib, seaborn and plotly, design principles, and accessibility considerations.

**Intended use.** Its description names four situations: building charts, choosing the right chart type for a dataset, creating publication-quality figures, and applying design principles like accessibility and color theory. The frontmatter, the metadata block at the top of the file, includes the line `user-invocable: false`.

**House style.** The Python patterns begin with a setup block that imports matplotlib.pyplot, matplotlib.ticker, seaborn, pandas and numpy, then applies the `seaborn-v0_8-whitegrid` style and overrides matplotlib's default settings through `plt.rcParams`:

```python
plt.style.use('seaborn-v0_8-whitegrid')
plt.rcParams.update({
    'figure.figsize': (10, 6),
    'figure.dpi': 150,
    'font.size': 11,
    'axes.titlesize': 14,
    'axes.titleweight': 'bold',
    'axes.labelsize': 11,
    'xtick.labelsize': 10,
    'ytick.labelsize': 10,
    'legend.fontsize': 10,
    'figure.titlesize': 16,
})
```

Text sizes therefore step down from 16 for figure titles to 14 for bold axis titles, 11 for the base font and axis labels, and 10 for tick labels and legends.

**Color.** Three palettes follow under a comment that calls them colorblind-friendly. The categorical one is a list of six hex colors, while the sequential and diverging ones are each a single name:

```python
PALETTE_CATEGORICAL = ['#4C72B0', '#DD8452', '#55A868', '#C44E52', '#8172B3', '#937860']
PALETTE_SEQUENTIAL = 'YlOrRd'
PALETTE_DIVERGING = 'RdBu_r'
```